A data analyst named Tomás has been handed a file of per-call records from a load test of his team's MCP server, and he needs to know what each field means before charting it.

The file came from the MCP Inspector CLI, where `--output <path>` in a `--load` run writes one NDJSON line per measured call:

```json
{"seq":18,"worker":0,"startMs":415.02,"latencyMs":30001.4,"outcome":"error","message":"Request timed out"}
```

`seq` is the run-wide call number, and `worker` identifies the worker that made the call. `startMs` counts from the start of the run. In a stepped run, which executes consecutive stages at rising load levels, it counts from the start of the stage, so Tomás should group by stage before plotting against time. Two fields are conditional: a scenario run (`--load-scenario`, a weighted mix of calls) adds `step`, and a stepped run adds `stage`.